**Hex colors in `pptxgenjs`**

Hex colors in `pptxgenjs` take no `#` and never have 8 digits, according to the `pptx` skill in Anthropic's anthropics/skills repository. Both `"#FF0000"` and alpha baked into the hex, as in `"00000020"`, corrupt the file. Translucency has its own options: `transparency: 0-100` on fills and images, and `opacity: 0.0-1.0` on shadows. Each of those two is silently ignored where the other belongs. The correct color form is:

```js
color: "FF0000"
```